A `<system_warning>` tag follows each tool call when the model is Claude Sonnet 4.5 or Claude Haiku 4.5, the only two models with context awareness (automatic tracking of remaining context). The Claude API injects it; developers never send it.

```xml
<system_warning>Token usage: 35000/200000; 165000 remaining</system_warning>
```

In this example, 35,000 tokens of a 200,000-token window are used and 165,000 are still free. Note that Claude Sonnet 4.5 is retired on Anthropic-operated platforms; partner-operated platforms follow their own retirement schedules.